**Parsing a page of organization members from the Claude API**

A client reading a page of members gets the records themselves plus the information needed for paging. The records are `OrganizationUser` objects held in an array called `data`. The IDs at the start and end of that array appear in `first_id` and `last_id`, and code should allow for null in both because each is typed as a string or null. A true-or-false `has_more` reports whether further results exist in the requested direction. This four-field object is what List Users (`GET /v1/organizations/users`) returns.